A second try raises the pass rate somewhat even when the effort level does not change. In Anthropic's Claude Opus 5.5 results on a SWE-bench Pro subset, retrying the failures of a `high` effort run, again at `high`, matched the score of starting cheap and escalating, while costing more. Effort here is the Claude API control over how much the model thinks and verifies. Lower spend is therefore the reason to choose the policy of re-running failures at higher effort, since its small score gain mostly reflects the extra attempt.